A team that wants its pull requests checked for security vulnerabilities automatically begins in the GitHub Actions settings of its repository. From there, the installation follows the guide published at https://github.com/anthropics/claude-code-security-review, and the final task is configuring everything to fit the team's own security requirements. What this procedure installs is the GitHub action for Claude Code's automated security reviews.